**What is the `inbound/` folder in the Litigation Counsel Plugin actually for?**

In the litigation-legal plugin (the Litigation Counsel Plugin) of Anthropic's GitHub repository anthropics/claude-for-legal, the `inbound/` folder holds triage and response work for legal correspondence that arrives from the outside world. Five kinds of item are named for it: demand letters the company has received, subpoenas served on the company, regulator inquiries, preservation demands, and cease-and-desist letters aimed at the company. The common thread is direction: someone else sent the item to you. As with every output of the plugin, the analyses and responses prepared there are drafts for attorney review, not legal conclusions.